**A cleanup-only code review in Claude Code**

Reuse, simplification, efficiency and altitude are the four areas examined by a cleanup-only review in Claude Code, Anthropic's agentic coding tool, and the review applies the fixes it finds. It differs from the full bug-hunting review started by `/code-review --fix`. As of version 2.1.154, the command that performed the cleanup pass, in place of that full review, was `/simplify`.